The "Your own CA" option for a Claude Enterprise MCP tunnel allows reuse of a certificate authority (CA) that you already created for this option. Two conditions apply: the CA is active on the tunnel, and setup hasn't refused it. Use its `ca.crt` and `ca.key`, and skip both creating a CA and adding it to the tunnel. Several clusters sharing one CA is a case of such reuse.